Sofia leads a small team and wants three remote colleagues to use one shared MCP debugging setup. Her shortcut would be to open it to the network and drop the token so nobody has to deal with it.

The MCP Inspector (v2) warns against exactly that pairing: never use `DANGEROUSLY_OMIT_AUTH` together with a non-loopback bind. Without auth, anything reaching the port can spawn processes as the user running the Inspector and use the OAuth tokens it holds. Even with auth on, the start page reveals the token to whoever loads it. To let others in, Sofia needs a real access-control boundary in front of the Inspector. Three options fit: an authenticating reverse proxy, an SSH tunnel, or a private network.